A support agent opens a ticket from someone asking what personal information the company holds about them. She handles the first response and wants to take the steps in the right order.

Claude for Legal's `privacy-legal` plugin handles this kind of message, a DSAR (data subject access request), with a guided command:

```
/privacy-legal:dsar-response
```

It walks the user through five steps in sequence: classify, verify, locate, exemptions, draft. That covers identity verification, a walk through the company's systems, a check of exemptions and a draft response. To know where to look, the command uses the systems list in the plugin's config CLAUDE.md. Support and CS staff are meant to use it for first-line response with escalation, and the draft goes to attorney review.